**Loopback redirect URIs and Claude Code**

Port-agnostic loopback matching, defined in RFC 8252 section 7.3, is how an authorization server should check the `redirect_uri` that Claude Code sends. The server compares the requested value against the `redirect_uris` in Claude's Client ID Metadata Document (CIMD), the registration document fetched from the `client_id` URL. For loopback IP values such as `http://127.0.0.1/…` and `http://[::1]/…`, the port is ignored in that comparison. The reason is that Claude Code is a native OAuth client and binds an ephemeral port at runtime, which the server can't know in advance.